An escape-room company lets Claude look up room schedules through a server on its Kubernetes cluster. One morning the gateway piece of that deployment reports a visitor it didn't expect: `connection from a non-loopback address`.

The deployment is a Claude Enterprise MCP tunnel installed with Helm, and the line comes from the tunnel's proxy. On Helm, only the tunnel client in the proxy's own pod should connect to it, so the message means that something else did. Two checks apply:

1. In `values.yaml`, `networkPolicy.ingress.enabled` must be `true`.
2. The cluster's network plugin must enforce NetworkPolicy.

Confirm both, and apply the change after editing the setting. This reading is specific to Helm. Docker Compose installs log the warning for each request, and there it is expected when `peer_addr` is the `tunnel-client` container's address.